The six `anthropic-priority-` response headers appear on the Claude API when a `service_tier="auto"` request targets a model with a Priority Tier commitment (legacy, no longer sold). Input and output each get a limit, a remaining count and a reset time:

```text
anthropic-priority-input-tokens-limit: 10000
anthropic-priority-input-tokens-remaining: 9618
anthropic-priority-input-tokens-reset: 2025-01-12T23:11:59Z
anthropic-priority-output-tokens-limit: 10000
anthropic-priority-output-tokens-remaining: 6000
anthropic-priority-output-tokens-reset: 2025-01-12T23:12:21Z
```

Their presence indicates that the request was eligible for Priority Tier, even if it was over the limit.